**How many betas does an async summary need?**

Just one beta has to accompany a Messages API integration that summarizes a Claude conversation in parallel with new turns. Where that value travels depends on the platform: applications on Amazon Bedrock (bedrock-runtime) get the feature through the InvokeModel API and must place the beta inside the body of the request. The feature, still in beta and limited to select models, is background compaction (async compaction), and the value it requires is `compact-2026-09-04`.